**Telling whether a tau2-bench simulation passed**

To find out whether the agent passed in a given tau2-bench simulation, check whether its reward equals 1.0. That number sits inside each item of the `simulations` list in a run's `results.json`, at the path `reward_info.reward`. This layout is described in the tau2-bench reference file of the eval-audit-and-sweep skill, which Anthropic published for its "Picking the Right Model" workshop at the Code with Claude conference.